Henrik, a technical writer, is drafting an internal guide for teams that deploy agents. He wants a complete list of the capabilities that can be adjusted one at a time, spelled exactly as engineers must type them.

For the `anthropic_beta_agent` resource, the Claude Managed Agents agent in the public beta Anthropic Terraform provider, that list belongs to `tools.agent_toolset_20260401.configs`, the list of per-tool configuration overrides for the toolset. It accepts optional blocks for eight tools: `bash`, `edit`, `glob`, `grep`, `read`, `web_fetch`, `web_search` and `write`. The two web tools are written with underscores. An override is keyed by the tool's name, so Henrik's guide lists all eight and adds an example that adjusts three of them:

```terraform
resource "anthropic_beta_agent" "guide_example" {
  model = { id = "claude-opus-5-5" }
  name  = "Guide Example"
  tools = [{ agent_toolset_20260401 = {
    configs = [
      { bash = { enabled = false } },
      { edit = { enabled = false } },
      { glob = { enabled = true } },
    ]
  } }]
}
```